When a caller on Claude Platform on AWS sends a request to `POST /v1/messages`, AWS IAM checks it against the `CreateInference` action. Counting tokens through `POST /v1/messages/count_tokens` is governed by a separate action named `CountTokens`. Looking up one model at `GET /v1/models/{id}` falls under `GetModel`, while retrieving the list of models at `GET /v1/models` falls under `ListModels`.